Workspace provisioning, data source/sink connections, processor lifecycle operations, debugging diagnostics, and tier sizing are all parts of working with MongoDB Atlas Stream Processing (ASP). In the MongoDB Atlas (Managed MCP) plugin, which is listed in the Claude marketplace, a single skill manages these ASP workflows. That skill is named `mongodb-atlas-stream-processing`.